While building an incident timeline tool for a manufacturing firm, a developer lines up events from the firm's Claude organization. One security sign-off appears to have ended automatically some time after the setting change that she suspects caused it, and she wonders whether her clocks are off.

The gap is consistent with how the Compliance API's Activity Feed stamps `org_security_control_attestation_updated` activities. These record changes to attestations, the values saved for security controls on the Security posture page. The meaning of `created_at` depends on who acted. For a person's change, where `actor` is a `user_actor`, it is the time of the change. For an automatic change, where `actor` is a `system_actor`, it is the time at which the change was recorded, and that can be later than the change itself.

Her timeline can therefore label people's changes "happened at" and automatic ones "recorded at".